**Runbook: the nightly pull of yesterday's Claude Code usage**

*Purpose.* Save one UTC day of records from the Claude Code Analytics API, an Admin API endpoint on the Claude API. On Claude Platform on AWS, use the **Usage** page in the Claude Console instead.

*Prerequisites.* Put a Console Admin API key in `ANTHROPIC_ADMIN_KEY`. A key scoped to a single workspace does not work.

*Script.*

```bash
DAY="$1"   # UTC date, for example 2025-09-08
URL="https://api.anthropic.com/v1/organizations/usage_report/claude_code?starting_at=$DAY&limit=1000"
CURSOR=""
while true; do
  BODY=$(curl -s "$URL$CURSOR" \
    -H "anthropic-version: 2026-10-21" \
    -H "x-api-key: $ANTHROPIC_ADMIN_KEY")
  echo "$BODY" | jq -c '.data[]' >> "usage-$DAY.jsonl"
  [ "$(echo "$BODY" | jq -r '.has_more')" = "true" ] || break
  CURSOR="&page=$(echo "$BODY" | jq -r '.next_page')"
done
```

*What the operator should know.*

1. The argument becomes `starting_at`, the only required parameter. It is a UTC date written YYYY-MM-DD, and each call covers that day alone. To fill a two-day gap, run the script twice.
2. Saved records show the day differently. Their `date` field is a complete RFC 3339 timestamp in UTC, such as `2025-09-08T00:00:00Z`.
3. `limit` is an optional integer. The script asks for the ceiling of 1000 records per page, and leaving it out would give pages of 20.
4. Every response body is a JSON object with `data`, `has_more` and `next_page`. The first is the array of usage records, the second says whether a further page is waiting, and the third is the cursor for it.
5. While `has_more` is `true`, the script resends the request with `next_page` copied into the optional `page` string. The token is opaque, so pass it along without editing it.
6. The run ends when `has_more` is `false`. A day that fits on one page closes with `"has_more": false, "next_page": null`, and the loop makes a single call.